**Q: I just merged the bot configuration for PR Steward. How can I confirm that it works without waiting for CI to break?**

Start Claude Code's PR Steward by hand on one of the bot's pull requests. Choose one that is open, isn't a draft and has auto-merge off, then comment from an account with write access:

```
@claude steward
```

The `claude-pr-steward-watching` label and a comment headed **Claude PR Steward** appear when it starts.

Allow for a delay on first setup. If `.claude/skills/steward/SKILL.md` had no `steward:` block until now, wait up to an hour after the block reaches the default branch. The repository's **Steward** option must also be **On** or **On (including drafts)**, and the bot's login must be among the listed users if **Runs for** is **Listed users only**.